**`message` and `message_from_url`: keep one**

`message` and `message_from_url` are the results of two separate requests in Anthropic's Python vision example for the Claude Messages API. The first request supplies the image as `base64` and the second supplies it as a `url`. Image and question are identical in both, so a developer's own code should send only one. Keeping the `url` version leaves this:

```python
import anthropic

message_from_url = anthropic.Anthropic().messages.create(
    model="claude-opus-5-6",
    max_tokens=1024,
    messages=[{"role": "user", "content": [
        {"type": "image", "source": {"type": "url", "url": "https://platform.claude.com/docs/images/vision-example.jpg"}},
        {"type": "text", "text": "What is in the above image?"},
    ]}],
)
```